An operations director at a logistics firm has watched six teams run separate AI pilots. Each one saved someone a few hours, yet none of them connects to how the company actually gets work done. She wants a talk that names this problem so she can share it with her leadership group.

The Code with Claude session "Building with Claude Managed Agents and Asana AI Teammates," from the San Francisco event, starts from that complaint. Its description claims that "Most of the AI value in your organization is locked in isolated experiments" and says this is not the "Agentic Enterprise" that people have been promised. It argues that AI can help ideate, orchestrate and complete the work, not just support it.

The session's page on claude.com has a "Watch recording" link, which she can use to view the talk before passing it on.